**Abandoning a stream once the refusal shows**

An application streaming a turn on a message thread (beta, header `message-threads-2026-08-12`) might stop reading as soon as it sees that the request was declined. The SDK thread helper handles that case as a refusal. The messages given to the call are withdrawn, the turn isn't kept, and the following turn is a new create request with the earlier conversation. A response read in full gets identical handling and is returned to the caller as usual. The trigger in both cases is `stop_reason: "refusal"`.